During a compromise response in Claude Enterprise, a later step may call for verifying MCP tunnels' certificates and tokens after one tunnel has already failed that verification. The engineer and the Owner can skip the failed tunnel, since a single failure is enough and no second round is required for it. The procedure that carries this rule is "check each tunnel," which ends by returning you to whichever step called for it.